`client.Messages.New` and `client.Beta.Messages.New` are two entry points in the Anthropic Go SDK, and the Anthropic-defined tool decides which one a request uses. Code execution declared with `CodeExecutionTool20260521Param` is non-beta and belongs on `client.Messages.New`. The advisor tool, declared with `BetaAdvisorTool20260301Param`, is part of the beta namespace, so its requests go through `client.Beta.Messages.New`.

```go
// CodeExecutionTool20260521Param -> client.Messages.New      (non-beta)
// BetaAdvisorTool20260301Param   -> client.Beta.Messages.New (beta namespace)
```